`enduser.sub` carries the IdP (identity provider) subject in telemetry. Claude Code 2.1.274, released on September 17, 2026, added it to the telemetry that Claude Desktop and Cowork send through a Claude apps gateway. The addition was reported for those two apps and for telemetry that travels through such a gateway.